A support engineer built an internal chat assistant with limits on turns and spending. One user hit the turn limit, sent another message, and carried on normally. Another hit the spending limit, and every later message ended with the same error.

Both outcomes follow from how the Claude Agent SDK treats caps with streaming input, where one session receives a series of messages. The session stays alive past a cap result. The count for `maxTurns` (TypeScript) or `max_turns` (Python) starts over, so the first user could continue. The total for `maxBudgetUsd` or `max_budget_usd` accumulates across messages, and once spend reaches the cap, later messages in the same conversation end with the same `error_max_budget_usd` result. A `/clear` starts the budget over, which is what the second user's conversation needs.